A travel agency's automation has Claude operate a booking program by screen, mouse and keyboard. It works with Claude Fable 5.2 on Amazon Bedrock. When the developer points the same tool definition at Claude Models on Google Cloud (Anthropic managed), the request is rejected, and a retry on the first-party Claude API is rejected as well.

The automation relies on computer use, and its definition names the tool version `computer_20251124`. Claude Fable 5.2 and Claude Mythos 5.2 reject that version on every platform except Amazon Bedrock. Success on Bedrock was the exception, so moving to yet another platform would produce the same rejection.

On Claude Models on Google Cloud (Anthropic managed), where computer use is supported, the version to use is `computer_toolset_20260801`. Code for either model that moves off Bedrock cannot keep `computer_20251124`.